Daniel's tool-call counter appears beside the spinner when he works locally in the Code tab of the Claude Desktop app. It vanishes when he opens a WSL session, and again when he connects to a build server through an SSH session.

The counter is a Claude Code mod, a plugin whose event handlers, called hooks, run inside Claude Code, and both gaps are expected. In a WSL session in the Desktop app, mods don't run because plugins aren't available in WSL sessions. In an SSH session in the Desktop app, a mod installed only on his computer doesn't run because Desktop doesn't copy its hooks to the remote machine. In both cases nothing the mod draws is shown either. To see the counter, Daniel can use a Code tab session that is neither WSL nor SSH, or run `claude` in a terminal.